`outputs`, spelled `Outputs` in C# and Go, is the array on a Claude Managed Agents dream that carries the ID of the new memory store the dream produces. The ID shows up soon after the status turns to `running`, at the point when the workflow has finished cloning the input store. For a brief time before that, a `running` dream may report the array as empty. Dreams, which reorganize agent memory from past sessions, are a research preview on the Claude API.